**Using different settings than the level above provides**

An organization owner in Claude for Government may want a different tool policy or address for an MCP (Model Context Protocol) server that the tenant already supplies. Provided no higher level has locked the **Connectors** card, the owner clicks **Add connector** and reuses the existing name. Nothing carries over from the original, not even its stored secret, so the owner needs to supply the server address, the authentication, and the tool policy afresh. This same-name replacement is how an inherited connector is changed for members at one level.